**Q: I just became an admin for our Claude for Teams plan. Where do I see what people spend on Claude Code, how do I cap it, and can I get numbers per person?**

On Claude for Teams or Enterprise, those three jobs map to these places:

- **See spend:** the spend report in org analytics.
- **Cap spend:** spend limits in admin settings.
- **Per-user reporting:** the spend report CSV, and on Enterprise also the Enterprise Analytics API.

Since you're on a Teams plan, the spend report CSV is the per-user source from this list that applies to you, because the Enterprise Analytics API is for Enterprise. Claude Code's OpenTelemetry export also works on every setup if you want per-user token and cost metrics streamed into your own observability stack.